`IZoomVideoSDKDelegate` is the interface through which the Zoom Video SDK for Windows delivers events, following the observer pattern. An app subclasses it and overrides its callbacks. The Zoom plugin's Windows guide warns that all 80+ methods must be implemented, even those the app does not need, which can be left with empty bodies:

```cpp
class MyDelegate : public IZoomVideoSDKDelegate {
public:
    void onError(ZoomVideoSDKErrors errorCode, int detailErrorCode) override {}
    // etc.
};
```